`baggage.set_baggage` from the OpenTelemetry Python package adds the `user.id` baggage entry that sets `user.id` on Claude API spans. Pass its result to `context.attach`, make the Anthropic Python SDK call inside `try`, and hand the returned token to `context.detach` in `finally`:

```python
from anthropic import Anthropic
from opentelemetry import baggage, context

client = Anthropic()

token = context.attach(baggage.set_baggage("user.id", "4f2a"))
try:
    message = client.messages.create(
        model="claude-opus-5-6",
        max_tokens=1024,
        messages=[{"role": "user", "content": "Hello, Claude"}],
    )
finally:
    context.detach(token)
```